Pattern 4 in the verifier patterns file of Anthropic's math-olympiad plugin, titled "Would it prove a famous open problem?", comes with an example of the error it catches. A proof claims a bound "for all Dirichlet series with property P". Applied to ζ, that bound would prove Lindelöf. The file's diagnosis is that the proof treated arithmetic input as generic.